**Matching a measurement need to an instrument**

For imaging, solid tumors point to RECIST v1.1 and lymphoma points to Lugano. Cognition can be assessed with MMSE or MoCA, and function with Karnofsky, ECOG or the Barthel Index. Quality of life has EQ-5D-5L, EORTC QLQ-C30 and SF-36 as options, while symptoms call for disease-specific scales. These pairings come from Anthropic's clinical-trial-protocol skill (anthropics/healthcare on GitHub), which offers them as examples and tells Claude to use whichever suits the indication.